# Showing "Internal" instead of a long identifier

A drone racing league's review screen should show each upload's classification in words, yet the payload holds only hexadecimal identifiers. The payload is an Inference hooks file frame (Claude Enterprise only; file checks are in beta), and each Microsoft Purview Information Protection label in it has three fields:

```json
{
  "type": "mip",
  "label_id": "33333333-3333-3333-3333-333333333333",
  "entra_tenant_id": "44444444-4444-4444-4444-444444444444"
}
```

`label_id` is the label's GUID, in lowercase and without braces. `entra_tenant_id` is the GUID of the tenant that the label names, in the same form, and it is `null` when the label doesn't name exactly one as a GUID.

The words have to come from the league's own table, keyed in that format. In Python:

```python
NAMES = {"33333333-3333-3333-3333-333333333333": "Internal"}
shown = NAMES.get(label["label_id"], "Unrecognized label")
tenant = label["entra_tenant_id"] or "no single tenant"
```